**Why did Salesforce pick Claude Code for its engineers? I assumed it came down to handling a huge codebase.**

That assumption matches the stated reason. According to Anthropic's Salesforce case study, originally published Oct 26 2026, Salesforce made Claude Code the primary AI agent across its engineering organization for Claude Code's ability to reason reliably over the company's enormous codebase. Two details of the wording are worth keeping: the role was "primary AI agent," and its scope was across engineering, not a single team. The study presents this choice as part of Salesforce rebuilding how it develops software with Claude Code.